**What should Claude check before rendering Word documents in k12-lesson-differentiation?**

By the time rendering begins, `differentiation.json`, the file that the documents are rendered from, has already been written in an earlier step (5a). Before rendering on the Word path, the k12-lesson-differentiation skill in Anthropic's anthropics/k12-teacher-skills repository tells Claude to read the "Word path only" part of `references/differentiation-json.md`. That part explains how the renderer reads headings, tables, writing space and print-safety. Claude then adjusts `differentiation.json` if needed. The document templates in the subject file apply on this path as written.